**Just checking my understanding: the `frontend-design` skill is meant to produce real, running code, with a push away from that generic AI look?**

Yes, on both counts. `frontend-design` is the third example skill in Anthropic's article "How to create Skills", dated November 19, 2025. It guides the creation of distinctive, production-grade frontend interfaces that avoid generic "AI slop" aesthetics, and it tells Claude to implement real working code with exceptional attention to aesthetic details and creative choices. Its description, the field that determines when a skill activates, says: "Use this skill when the user asks to build web components, pages, or applications." The user supplies the requirements and may add context about purpose, audience or technical constraints.